**Q: Every single request through our new Claude Enterprise MCP tunnel is failing. We added one CA, the issuing one that sits beneath our corporate root, and nothing complained. Could that be related?**

Very likely. A certificate authority (CA) that sits beneath another root is an intermediate CA, and an MCP tunnel in Claude Enterprise requires a private, self-signed root. The upload doesn't flag the mismatch: an intermediate CA goes in with no error. The problem appears at request time, because each request fails when the tunnel has no other CA, which matches your setup. Add a private, self-signed root that is dedicated to the tunnel. For a newly created CA, use ECDSA P-384.